Running an embedded Component View meeting against Zoom for Government endpoints takes two values at initialization, as the Zoom plugin's Meeting SDK web reference in Anthropic's knowledge-work-plugins repository shows. One is a URL on `source.zoomgov.com` ending in `/lib/av`, and the other is the host `www.zoomgov.com`. After `ZoomMtgEmbedded.createClient()` returns a client, they are passed to `client.init()` under the names `assetPath` and `webEndpoint` respectively.

```javascript
// Component View, Zoom for Government
const client = ZoomMtgEmbedded.createClient();
client.init({
  assetPath: 'https://source.zoomgov.com/{VERSION}/lib/av',
  webEndpoint: 'www.zoomgov.com'
});
```